**Exam problem with model solution: predict the next request**

*Background.* The tool runner in the Claude SDKs (beta) repeats a cycle: send its state to the Messages API, yield the response, let your loop body run, then check for modifications. Unmodified history gets the assistant message and tool results appended when there are tool calls, and the loop exits when there are none. Modified history is used as it stands.

*Problem.* Claude has just responded with a tool call. What does the next request contain after each loop body?

(a) Python:

```python
runner.set_messages_params(lambda params: {**params, "max_tokens": 2048})
```

(b) TypeScript:

```typescript
runner.setMessagesParams((params) => ({ ...params, max_tokens: 2048 }));
```

(c) Describe a situation in which the TypeScript behavior is what you want.

*Solution (a).* The request has a limit of 2048 tokens plus the assistant message and the tool result. Python's `set_messages_params()` touches parameters alone, so the automatic append proceeds. The Python method that suppresses the append is `append_messages()`.

*Solution (b).* The request has the new limit and the old messages. In TypeScript, `setMessagesParams()` and `pushMessages()` each flag the state as managed by your code when called in the loop, so this iteration's assistant message and tool result are dropped.

*Solution (c).* Retrying a truncated response. When `message.stop_reason === "max_tokens"`, read `current` from `runner.params.max_tokens` and `break` if it has reached a ceiling such as `MAX_TOKEN_CEILING = 8192`. Otherwise compute `doubled = Math.min(current * 2, MAX_TOKEN_CEILING)` and call `runner.setMessagesParams((params) => ({ ...params, max_tokens: doubled }))`. Dropping the message is the goal there, because the same turn is resent without the cut-off text.